**An agent that seems more or less thorough than the same model called directly**

A developer notices that an agent in Claude Managed Agents spends tokens differently from plain Messages API calls to the identical model, although no level was chosen in either. One possible cause is the fallback: for some models, the two products use different default effort levels. Effort is never off in Managed Agents, so the remedy is to supply a value. It can go in a session's model override, or on the agent's model object as `effort`.